The Claude Code OTel quickstart is the starting point for custom Claude Code telemetry on Google Cloud. It configures Claude Code to export OpenTelemetry (OTel) straight to the Google Cloud Observability suite, including Cloud Logging and Cloud Monitoring. Logs are also routed into partitioned BigQuery tables, one per event type: API requests, tool decisions, tool results, assistant responses and completed hook executions. The quickstart ships SQL queries for spend per developer/model, tool success and latency, hook wait time, and per-turn and per-session analytics.